**Rotated my token, but Terraform doesn't notice the new `token_wo`. Bug?**

*Anthropic Terraform provider, `anthropic_beta_vault_credential`. I passed in the new secret and expected an update.*

This is expected behavior. In the Anthropic Terraform provider (in beta), `token_wo` is a write-only argument, so Terraform sends its value to the API without storing it in state or plans. Terraform can't detect when such a value changes, and the API never returns secrets. For that reason, every write-only argument has a companion argument ending in `_wo_version`. For `token_wo`, the companion is `token_wo_version`. After you rotate the secret, supply the new value and also change `token_wo_version`. Changing the version argument is what makes Terraform send the new value.